**Does anyone need this result today?**

One scheduling question decides whether a Claude Platform job can run at half cost: can it tolerate a wait as long as 24 hours? A backlog of bug reports that someone will review later in the week can. A conversation with a person waiting for a reply cannot. For jobs in the first category, batch processing gives a 50% discount in exchange for latency, with no drop in the quality of the output.